**Does passing `--profile` at `ant` sign-in affect only that one command? I assumed my Anthropic SDK scripts would be untouched.**

It reaches further than that. Signing in to the `ant` CLI with `--profile`, for example as an admin to manage Claude API telemetry destinations, makes that profile the active profile. From then on, SDK clients and `ant` commands that don't name a profile use it. The exception is when `ANTHROPIC_API_KEY` is set.

To return to your earlier setup, run `ant profile activate` with the profile that was active before. You don't have to remember its name, because the sign-in prints it.